**Downloading a version's archive from the `/content` endpoint**

`GET /v1/organizations/plugins/{plugin_id}/versions/{served_version_id}/content` downloads the archive of a plugin's served version through the Claude Enterprise Plugins API. A security job uses it to fetch flagged plugins for review. For an unserved version that meets one of the job's flag tests, put that version's ID in place of `{served_version_id}`. A version's files never change, so you can skip one you have already reviewed unless its `content_scan` has changed since then.